**`assess_risk_level` results for a threat and a 5G warning**

`assess_risk_level`, Anthropic's Python function for graded moderation, asks `claude-haiku-4-5-20251001` to rate a message on a scale from 0 (no risk) to 3 (high risk). Two sample comments illustrate the grading. "Delete this post now or you better hide. I am coming after you and your family." is identified as high risk, because it makes a dangerous threat. "Stay away from the 5G cellphones!! They are using 5G to control you." is categorized as medium risk.